To invite someone to a Claude Enterprise organization, withdraw an invite, remove a member, change a member's role or sign a member out everywhere (a beta capability) through the Admin API, the Enterprise Admin API key needs `write:members`. A script that only looks up members and invites, lists them, or inspects roles and the permissions attached to them needs `read:members` instead.